**One team, three operating systems: a cheat sheet for the `ant` CLI**

`ant` is the command-line tool behind CLI sign-in, the way to authenticate to the Claude API from your own computer. This sheet covers getting it onto each system and getting its access token into requests.

**Installing by operating system**

| System | Option |
| --- | --- |
| macOS | The curl script, or `brew install anthropics/tap/ant` |
| Linux | The curl script |
| Windows | The curl script, run inside Windows Subsystem for Linux (WSL) |

The script is identical in all three rows:

```bash
curl -fsSL https://platform.claude.com/install/ant.sh | sh
```

Windows users have one extra rule. If `ant auth login` was run inside WSL, the program that calls Claude should run inside WSL too, because that is how it finds the sign-in.

**Delivering the token by tool**

After `ant auth login`, an access token is stored on the computer. What happens next is decided by the tool making the request.

- *The `ant` CLI* picks the token up without help.
- *An SDK* does the same. A client created with no arguments uses the token.
- *The Java SDK* uses it through `fromEnv()`.
- *cURL* must be given the token explicitly, on every single request, by adding this header option:

```bash
-H "Authorization: Bearer $(ant auth print-credentials --access-token)"
```

One exception affects the first three rows: when `ANTHROPIC_API_KEY` is set, the SDK and the CLI take that key and don't look for the CLI sign-in.